Too many yellow rows clutter the plugin review queue at an e-learning company, and a developer proposes hiding mere warnings. For a security inventory on the Plugins API (Claude Enterprise only), the scan tests flag a plugin in two cases:

- `content_scan.assessment` is `warn`, `fail` or `unknown`.
- `content_scan.status` is `errored`, which comes with no `assessment`. A `null` `reason` there stays while the compliance configuration that prevented the scan is in place, so that plugin is flagged on every run.

Hiding `warn` has a cost. In claude.ai, organization owners and members whose custom role can manage Libraries can allow a version whose scan failed. The API can then report that scan as `completed` with `warn`, and nothing in the response shows that it was allowed. Leave `warn` out only if you accept every failed scan allowed there.